Which resource can a session in a self-hosted Claude Managed Agents (beta) environment have attached? Files and GitHub repositories are rejected there, which leaves exactly one accepted type: `memory_store`. That type comes with a timing limit regardless of the environment. It has to be included when the session is created, because AddResource (`client.beta.sessions.resources.add` in Python and TypeScript) handles `file` and `github_repository` resources and does not attach a memory store to a session that already exists.